**Catching every kind of edit to one Bundle**

A full picture of one Claude Tag Bundle's edits requires several Activity Feed event families. Credentials have `ccr_agent_proxy_credential_` events, and domain entries appear under `ccr_agent_proxy_rule_` events. Edits to instructions, repositories or plugins arrive as `ccr_agent_proxy_profile_updated`. The common key is `profile_id`, which holds the Bundle's `id`, although events for some replaced secrets lack it there. The Claude Tag API behind scripted edits is in beta for Claude Enterprise organizations.